Three Google Kubernetes Engine (GKE) clusters, three different versions: a developer at a freight-brokerage tool must stop each one from upgrading itself until the rate-comparison agents' sandboxes have been migrated.

Self-hosted Claude Managed Agents sandboxes on GKE have to move from the Agent Sandbox add-on's `v1alpha1` API to `v1beta1`, because GKE's automatic upgrades replace the old API. To hold those upgrades, configure a GKE maintenance exclusion that matches the cluster's version:

| GKE version | Exclusion |
| --- | --- |
| 1.35, or a 1.36 patch from 1.36.3-gke.1767000 | `no_minor_upgrades` |
| An earlier 1.36 patch, or 1.37 | `no_upgrades` |

GKE limits the length of a `no_upgrades` exclusion. With either kind, finish the move before the exclusion ends. A cluster that has already reached 1.37.2-gke.1325000 or later while still on `v1alpha1` needs cluster recovery and must not start with the move.